**Anthropic's Consumer Terms of Service: the April 15, 2024 revision**

Anthropic, the company that makes Claude, changed its Consumer Terms of Service with effect from April 15, 2024. It announced the revision in a Claude Help Center article titled "Terms of Service Updates", which gave users a summary of what was different.

The article opened with the company's reason for revisiting its terms. Anthropic said that it reviews its policies and terms to make sure it is providing the highest level of protection and clarity for its users.

Four key changes made up the summary. The first was enhanced clarity, the second was an updated definition of the term "Providers", the third was clearer wording about software updates, and the fourth was clearer wording about open source software.

The first of these concerned how the document reads. Anthropic reorganized the Terms of Service and simplified them so that people could understand them more easily. The company noted that it did this work with some help from Claude, so its own AI model contributed to the rewrite of the terms.

The remaining three changes each addressed a particular subject. One dealt with which parties count as Providers and how certain provisions apply to them. Another covered how Anthropic's software is updated. The last covered the open source software that Anthropic's software may include and the licenses attached to it.